**Remote Control in Claude Code**

Remote Control is the Claude Code feature for continuing a local session from a phone or another device. Someone who started working with Claude Code, Anthropic's agentic coding tool, on their own computer can step away from the desk and keep working from a phone or any browser. Among the options for moving work between devices, Remote Control is the best fit when the goal is to carry on an existing local session.